The `max_tokens` limit on a Claude Sonnet 5.6 request is shared between thinking and the visible answer. Because thinking counts toward it, a Messages API response can finish with `stop_reason: "max_tokens"` while no text has been written yet. The tokens spent on thinking are billed as output. The parameter is named `maxTokens` in the Java and PHP SDKs and `MaxTokens` in the C# and Go SDKs. In Python, the stop reason can be printed like this:

```python
print(f"Stop reason: {response.stop_reason}")
```